**Step 5 of the launch-review skill: Assemble the review**

Step 5 of the launch-review skill in the product-legal plugin (Anthropic's claude-for-legal GitHub repository) covers formatting the review memo. It tells Claude to follow "Launch review process → output format" in the plugin's config file, `~/.claude/plugins/config/claude-for-legal/product-legal/CLAUDE.md`. Claude also prepends the work-product header defined under `## Outputs` in that file. The header is not the same for everyone: it differs by user role, which the config records under `## Who's using this`.